**"Limited to billing customers": effects on your organization**

"Limited to billing customers" describes a restriction that Anthropic can place on an organization using Claude Platform linked billing, a beta in which customers' Claude organizations pay for an app's Claude API requests. A limited organization can't pay for requests itself. Consequently, any error fix that says to send a request billed to you doesn't work for it. Message Batches is also unavailable: the attempt to create a batch returns a `403 permission_error`, and that response has no error code.